Claude Science can be identified by its address when it opens in a browser. The old Claude Science desktop app, which has closed, used an address on the user's own computer beginning with `http://localhost`. The current Claude Science, which is part of Claude, appears at claude.ai. This check applies only when Claude Science opens in a browser.